Prosper Global works with Anthropic in two ways: the Claude Enterprise interface for day-to-day work, and the Claude API for production work such as automated grading. Both fall under one set of commercial terms and one Data Processing Agreement. The organization filled out its vendor security review forms and a formal privacy impact assessment using Anthropic's published documentation. Nayid Orozco, its AI Solutions and Delivery Manager, said that for a nonprofit without a large procurement or security team, this consolidation "genuinely shortened the review."